**`claude_code_personal_environments_disabled`**

This boolean in the Claude Compliance API's effective organization settings reports whether members are blocked from creating personal Anthropic-hosted environments for Claude Code, and from starting cloud sessions or scheduled tasks in those environments. Its direction is the opposite of its admin setting, "Allow members to create personal environments": the API value is true when that setting is off. It is retrieved with GET `/v1/compliance/organizations/{organization_id}/settings`.